**Choosing database columns for Managed Agents workflow events**

Suppose a team wants to store workflow history from Claude Managed Agents (beta) in its own tables. The `workflow_run.*` events appear on a session's stream when the session's agent has dynamic workflows turned on. Three tables cover them.

**runs.** Insert a row on `workflow_run.created`, taking `workflow_run_id`, `name`, `description` and `phases`, the list of phases declared for the run. C# and Go capitalize these as `WorkflowRunID`, `Name`, `Description` and `Phases`. Add a nullable column for the ending and fill it from `workflow_run.status_ended`, where the `type` inside `result` (`Type` and `Result` in C# and Go) tells how the run ended.

**phase_events.** Record one row when `workflow_run.phase_started` reports entry into a phase and another when `workflow_run.phase_ended` reports the exit. Both supply `workflow_run_id` and `workflow_run_phase_id`. Make `phase_started_id` nullable, since it is the field that the ended event adds.

**run_errors.** Write the `error` field (`Error` in C# and Go) of every `workflow_run.error` here. Do not require a run ID on this table. The same event also reports a start that the server refused, and when no run was created `workflow_run_id` is `null`. That value surfaces as `None` in Python, `nil` in Ruby, `Optional.empty()` in Java and `""` in Go, so a Go writer has to convert the empty string to a database null.

Write order matters for failed runs: `workflow_run.error` comes before `workflow_run.status_ended` and holds the same error. An error row whose run has no ending yet is a normal state.